**Identity providers that accept any loopback port**

An identity provider that follows the RFC 8252 native-app pattern allows loopback redirects on whatever port the app uses. Microsoft Entra ID offers this through its **Mobile and desktop applications** platform. It suits Workforce Identity sign-in in Claude Desktop on 3P with Google Cloud's Agent Platform (formerly Vertex AI), where the operating system selects the callback port at sign-in time. No fixed port is needed, so give `redirectPort` in `inferenceVertexWorkforceOidc` no value and register the URI without a port: `http://127.0.0.1/callback`.